Audit events and per-IP sign-in rate limits in Claude apps gateway depend on the developer's IP address. The gateway finds that address by moving along the `X-Forwarded-For` chain past the hops it trusts, and it ignores the header unless the TCP peer is itself trusted. Trust covers the front end's source ranges and, for a load balancer or Ingress, its own IP address. A `gce-internal` GKE Ingress, for instance, needs the proxy-only subnet's CIDR and the Ingress's IP address. These entries belong in `listen.trusted_proxies` in `gateway.yaml`.